**"Issuer mismatch in authorization response (RFC 9207)" in Claude Code**

`Issuer mismatch in authorization response` appears in Claude Code's `/mcp` server menu after the browser step of an OAuth sign-in to an MCP server. It means the authorization server redirected back with an `iss` parameter that doesn't name the issuer Claude Code expected.

```text
Issuer mismatch in authorization response (RFC 9207): expected "https://auth.example.com", received "https://other.example.com"
```

The `expected` value is the issuer from the server's OAuth metadata. The `received` value is the `iss` that the redirect carried.